**Searching Anthropic's Go SDK for `ResourceToContent` turns up nothing, though my C# colleague uses it daily. Is it missing?**

Go has the helper under another name: `mcp.ResourceToBlock(resource)`. It is the client-side helper that converts a Model Context Protocol (MCP) resource to a Claude API content block, which you can then include in a message. The name varies across the Anthropic SDKs:

- Python: `mcp_resource_to_content(resource)`
- TypeScript: `mcpResourceToContent(resource)`
- C#: `BetaMcp.ResourceToContent(resource)`
- Go: `mcp.ResourceToBlock(resource)`
- Java: `BetaMcp.mcpResourceContents(resource)`
- PHP: `BetaMcp::resourceToContent($resource)`
- Ruby: `Anthropic::Mcp.resource_to_contents(resource)`

Java and Ruby spell it with the plural "contents". In Go, the function lives in the SDK's `mcp` subpackage.